**Ordering a prompt that turns plain questions into SQL**

To have Claude convert a natural language question into SQL with step-by-step reasoning, one working order is role, schema, examples, question, instructions. The prompt opens with "You are an AI assistant that converts natural language queries into SQL." The tables and columns follow inside `<schema>` tags, then worked examples inside `<examples>` tags, then the user's question inside `<query>` tags. Directions for the output format come last. This is the arrangement produced by `generate_prompt_with_cot`, a Python function in the Claude Cookbook's "Text to SQL with Claude" guide from September 23, 2024.

```python
user_query = "What are the names and hire dates of employees in the Engineering department, ordered by their salary?"
prompt = generate_prompt_with_cot(schema, user_query)
```